**My protocol change was accepted. Why can't my sponsor mark it final yet?**

In the Model Context Protocol (MCP) process, a Standards Track Specification Enhancement Proposal (SEP) that introduces or modifies observable protocol behavior has a conformance requirement to meet first. It cannot reach `final` until the conformance repository at github.com/modelcontextprotocol/conformance holds three things:

1. A scenario tagged with your SEP number that targets the repository's draft spec-version tag.
2. A traceability file, `sep-NNNN.yaml`, that connects the SEP's normative statements to checks or documented exclusions.
3. That scenario passing against the SEP's reference implementation.

The `accepted` status means approved but still awaiting specification text, a reference implementation and conformance. Standards Track SEPs with no observable protocol behavior are exempt, and so are Process and Informational SEPs.